Ten minutes of setup yields a working practice profile, and a month of use yields one that reads as if the user had written it. That is the claim of a closing note in Anthropic's litigation-legal plugin, where the practice profile is the configuration file built from a setup interview. The same note treats an output that feels off as usually a sign of a position to tune, and says the output will identify which position. Claude is directed to deliver it by the `cold-start-interview` skill in the claude-for-legal GitHub repository.